`commit-commands` is a Claude Code plugin published in Anthropic's official marketplace, `claude-plugins-official`. It adds commands for committing, pushing, and opening pull requests. After installation, its skills appear under the plugin's name when you type `/`; one of them is `/commit-commands:commit`. In a terminal session on Claude Code v2.1.339 or later, this command installs it at user scope with no confirmation step:

```text
/plugin install commit-commands@claude-plugins-official
```